**Reading `messages.N` in the effort-change error**

`messages.N` at the start of this Claude API 400 error gives the position of the message that set a new effort level:

```text
messages.N: output_config.effort 'low' differs from the 'high' in effect before it; effort cannot change when thinking is disabled on this model. Use effort 'high', or enable thinking.
```

The error arises on Claude models that limit effort while thinking is off, whether through `"disabled"` or `"between_tools"`. In that state, they don't allow effort to change mid-conversation.